Server tools in the Claude API are tools that run on Anthropic's infrastructure. Examples include `web_search`, `web_fetch`, `code_execution`, and `tool_search`. Because Anthropic executes them, the developer sees the results directly without handling execution. The exception is when Claude calls a server tool in the same group of parallel tool calls as a client tool, meaning one that the developer's application runs.